**As the admin for our Enterprise plan, can I pick which plugins are allowed to push messages into my developers' Claude Code sessions?**

Yes. Plugins that push messages into sessions are channel plugins, and the managed-only setting `allowedChannelPlugins` chooses which ones your organization permits. Each entry names a plugin and the marketplace it comes from. When you set the key, your list replaces the default Anthropic allowlist and is not added to it. When the key is unset, Claude Code uses the default Anthropic allowlist.

The list takes effect only once channels pass the `channelsEnabled` gate for the account. On Team and Enterprise plans, and on Anthropic Console accounts with managed settings, that means setting `channelsEnabled: true`. On your Enterprise plan, an allowlist without that key leaves channels blocked.